**Q: The "sending…" spinner in my app clears fine for chat messages but sticks forever on tool results I return to a Claude Managed Agents session. It waits for `processed_at` to go from `null` to a date. What's different?**

Tool results never pass through the `null` state. Three event types skip the queued phase: `user.define_outcome`, `user.custom_tool_result` and `user.tool_result`. They are processed on receipt and echoed back with `processed_at`, the timestamp set when processing finishes, already populated.

Your spinner assumes that the first sighting is always `null`. That two-step sequence describes `user.message` and `user.interrupt`, which show `null` while queued and a timestamp afterwards. For the three types above, the transition you are waiting for doesn't happen. Treat a populated `processed_at` on first sighting as immediately acknowledged.